**Speaking a prompt instead of typing it**

Someone using one of the Claude mobile apps can say a request out loud rather than entering it on the keyboard. For example, a user who wants Claude to draft a short email can describe the email by voice. The feature that makes this possible is called dictation, and it offers speech as a way to enter a prompt for Claude.